Code that runs as the developer, outside the organization's deny rules, **Disabled built-in tools** and **Built-in tool policy**, is what a mod brings to Claude Code. A developer can get one by installing a plugin that contains it, by loading it with `--plugin-dir`, or by having Claude write it. Limiting mods costs developers their own hooks and also the hooks and mods in any plugin they add, including those from the organization's **Plugin marketplaces**. The limit is `allowManagedHooksOnly` with the value `true` in your Enterprise Admin Console JSON.